**I'm cleaning up after a migration of self-hosted Claude Managed Agents from `runc` to a sandboxed runtime. Can I archive the old sessions now and fetch their output files later?**

Reverse that order. Archiving a session deletes its `/workspace` volume, so copy out every file that you need before you archive anything.

Archiving is still how you end them. A move to gVisor or Kata doesn't change the sessions that came before it: they continue under `runc`, the standard container runtime, where agents' commands share the node's kernel. Go through those earlier sessions, save the files that matter from each one, and then archive them.